**Q: I'm fairly new to building agents, so bear with me. My understanding is that an agent on Claude Managed Agents can only ever start each session from scratch, with nothing carried over from earlier work. Is that right?**

That is mistaken for agents that use memory. Anthropic announced memory for Claude Managed Agents in public beta on April 23, 2026, for API accounts, and its purpose is exactly this carry-over. With memory, an agent built on Claude Managed Agents can keep what it learns during one session and use it in the next, instead of starting from zero each time. Anthropic's changelog illustrated the feature with a Managed Agents session in the Console in which the agent reads a team note from memory.